**Q: Commitment is on Claude Opus 4.6. Does it cover our Claude Sonnet 4.6 calls as well? Both are on the supported list.**

No. A Priority Tier commitment on the Claude API names one specific model version, along with its input and output tokens per minute and its duration. Claude Sonnet 4.6 supporting service tiers doesn't bring it under a commitment written for Claude Opus 4.6. To see which tier a Messages API request received, read `usage.service_tier`, shown here with the Python SDK:

```python
client = anthropic.Anthropic()

message = client.messages.create(
    model="claude-sonnet-4-6",
    max_tokens=1024,
    messages=[{"role": "user", "content": "Hello, Claude!"}],
    service_tier="auto",
)
print(message.usage.service_tier)
```

Adding a second commitment for Sonnet isn't possible, since service tiers are legacy and commitments are no longer sold.